A mobile app engineer watches her coding assistant appear to finish a refactoring job and then start working on it again without any new message from her. She installed a looping plugin the day before and wants to understand the sequence of events.

She is seeing one iteration of Ralph Loop, a Claude Code plugin in anthropics/claude-plugins-official, hand over to the next. In each iteration, Claude receives the same prompt and works on the task by modifying files. Then it tries to exit. A stop hook, the piece of the plugin that catches exit attempts, intercepts that exit and feeds the same prompt again. Because the edits from the previous round are still on disk, Claude sees its previous work in the files and improves it, and this cycle repeats until completion.